"Your own CA" splits the certificate work for a Claude Enterprise MCP tunnel among three parties. You create the certificate authority (CA). An Owner or Primary Owner then adds it in claude.ai. The tunnel stack's setup component issues the server certificate and takes care of renewing it. The CA key is in the deployment under this option, so it won't satisfy a need to hold that key outside.